Lena is adding a live token counter to a code-review bot written with the TypeScript Claude Agent SDK. She wants the counter to move every time Claude responds, but she has been looking for the counts at the top level of each assistant message and can't find them.

In the TypeScript Agent SDK they sit one level down. Every assistant message wraps a nested `BetaMessage`, reached through `message.message`, and that object holds the `id` and a `usage` object with `input_tokens` and `output_tokens`:

```typescript
// message is an assistant message
const id = message.message.id;
const input = message.message.usage.input_tokens;
const output = message.message.usage.output_tokens;
```

These counts describe one step, meaning a single request/response cycle inside a `query()` call. Lena should keep the `id` too. When Claude uses multiple tools in one turn, all messages in that turn share the same ID, so her counter must count each ID once.